Creating to-dos, projects, areas and tags in the Things task manager can be done from inside a conversation with Claude. The Claude marketplace lists an extension that offers this, along with managing the task workflow, and its listing tells users: "Create, manage, and organize your tasks directly from Claude conversations." That extension is Things (AppleScript), built for Claude Desktop.